**Q: My manager asked who in our Claude Enterprise org is spending far more this week than last. What's the recipe, and any traps?**

Request the trailing 2 weeks of daily cost from the Usage and Cost Analytics API (Python SDK, `read:analytics` scope):

```python
client = anthropic.Anthropic()

cost_rows = client.beta.organization.analytics.cost.list(
    starting_at="2026-06-09T00:00:00Z",
    ending_at="2026-06-23T00:00:00Z",
    time_bucket_width="1d",
    actor_types=["user_actor"],
    group_by=["actor"],
    limit=1000,
)
```

Collect every page, group the rows by `group.actor.user_id`, and sum each member's most recent 7 days and the 7 days before. Flag anyone whose recent week exceeds the prior week by a multiple you pick, such as three. The trap is data freshness: cost for recent days can still change, and the last day might be partial. Setting both `starting_at` and `ending_at` 1 day earlier leaves that day out.